For each of a startup's top ten customers, a founder can write down an estimated switching cost along with the automations that customer has built, the integrations it relies on, and the team workflows running through the product. Claude helps assemble the record. Anthropic's Founder's Playbook proposes this in its Scale stage chapter, in the part on making a product harder to leave, and calls it a workflow integration audit.